Suggested patches from the Claude Security plugin for Claude Code are meant to be reviewed and applied by the user, so a careless `git add` should not pull one into a commit. To prevent that, the report directory gets a `.gitignore` whose content is `*`. The file is added only if the report directory does not already have a `.gitignore`, and the script that adds it is `patch_artifacts.py`.